Seven tools give Claude its access to Plus AI for PowerPoint work. Two have names about creation, `create_presentation` and `create_presentation_with_agent`. Two more mention an agent session: `get_presentation_agent_session` and `continue_presentation_agent_session`. The remaining three are `open_presentation`, `list_files` and `upload_file`. Together they form the tool set of Plus AI MCP, a plugin listed on the Claude marketplace.